When WhatsApp messages fail, quality issues appear, statuses show gaps, templates need examining or sender health changes, the problem calls for diagnosis. Automations.app's WhatsApp Business Skills plugin, found in the Claude marketplace, has a skill that diagnoses all five of these. Its name is `whatsapp-deliverability-and-quality`.